Most Claude calls in an apartment-maintenance portal go to the standard address, but one diagnostic button has to reach a different URL with its own time limit. The C# developer plans to alter the shared client's settings, send the request, and change them back, and he worries about other requests running in between.

`WithOptions` in the Anthropic C# SDK removes the need to touch the shared client. Chained ahead of the call, it applies a modified configuration temporarily:

```csharp
var message = await client
    .WithOptions(options =>
        options with
        {
            BaseUrl = "https://example.com",
            Timeout = TimeSpan.FromSeconds(42),
        }
    )
    .Messages.Create(parameters);
```

`client` is the portal's `AnthropicClient`, and `parameters` is a `MessageCreateParams`. Because `WithOptions` does not affect the original client or service, there is nothing to restore, and tenants' ordinary requests keep their usual `BaseUrl` and `Timeout`.